Letting reviewers inherit the session's default model is a deviation that has to be logged during the cleanup that follows parity in a Claude Code language migration. The reviewers are supposed to use the model that the Model plan names, the plan approved at the feasibility gate, entered through the `[reviewer model]` placeholder. The requirement appears in "06 — Post-parity burndown", a prompt in Anthropic's Claude Code Migration Kit.